A car-rental assistant has a Java class for booking lookups, and the schema generated from it includes a `pattern` for reservation codes. Registering the class fails with an `IllegalArgumentException`, and the developer takes the error as the Claude API's verdict. It actually comes from the Anthropic Java SDK. The class-based `addTool()` on the beta `MessageCreateParams` builder checks, by default and locally, the JSON schema it derives from a tool class. That check resembles the API's supported subset of JSON Schema without matching it exactly. For instance, it rejects `pattern` and `default`.

To have the API judge this tool's schema, add a second argument:

```java
createParamsBuilder.addTool(FindBooking.class, JsonSchemaLocalValidation.NO);
```

`FindBooking` is the developer's class, `createParamsBuilder` is the beta builder, and `JsonSchemaLocalValidation` comes from `com.anthropic.core`. The setting applies only to that one tool.